**Every shared-workspace file looks unmarked**

A theater company keeps budgets and season plans in claude.ai projects. Its developer requests metadata for each project file to show the Microsoft classification, and the value is blank on every row, including workbooks that staff marked themselves.

That result is expected. The Compliance API reports Microsoft Purview sensitivity labels, in beta for Claude Enterprise organizations, in `purview_sensitivity_labels`. For project files, that field is always absent or `null` in file metadata and in chat messages.

The Activity Feed is the place to check. Its `claude_project_file_uploaded` and `claude_project_document_uploaded` activities can carry the field, so the feed might show a workbook's label. One gap remains there: Word and PowerPoint files in a project on claude.ai reach Claude only as text and have no labels in any of these places.